**How long does a token that a self-hosted Claude Managed Agents server sends to our MCP server stay good, and does shortening the setting cut off tokens that are already out?**

Five minutes by default. `agent_identity.token_lifetime` (environment variable `CMA_AGENT_IDENTITY__TOKEN_LIFETIME`, default `5m`) sets the gap between an agent token's `iat` claim, its issue time, and its `exp` claim, its expiry. Lowering it doesn't recall anything: a token that was already sent remains valid until the `exp` it carries.

The value has bounds on both sides. It can't be lower than `limits.mcp_call_timeout` plus `1m`, so a longer MCP call timeout raises the floor. It can't be higher than `15m`.